**Configuration on the device (Claude Desktop on 3P)**

Configuration on the device is the deployment style in which Claude Desktop on third-party (3P) keeps its settings in one of three places: a mobile device management (MDM) profile or registry policy, the local configuration file, or a bootstrap server that the device points to. The app reads the configuration at launch, or fetches it from that bootstrap server. In this style an MDM profile has one of two jobs: it carries the full configuration, or it carries the bootstrap keys.